**Should an agent act on the notification alone?**

Ingrid is designing an agent that pages an engineer whenever it is told an incident has opened. In testing, it paged someone about an incident that had already been closed, because the notices came in late and repeated.

Her agent subscribes through the Model Context Protocol (MCP) Events extension (SEP-3415, created 2026-10-05, status Final), which lets agents react to upstream happenings without a user present. Clients and agents should be designed to tolerate out-of-order and duplicate events. An agent needing stronger guarantees should use tools to read authoritative state and should not rely solely on event payloads. For Ingrid, that means calling a tool to check the incident's current status before paging.

Server authors have room as well. A server that needs stronger guarantees can implement them, because the cursor (its marker of stream position) is opaque and can encode whatever the server needs.